**Q: Which leftover "quick start" style settings will block startup when I upgrade self-hosted Claude Managed Agents from 0.17.0 or earlier?**

Release 0.20.0 doesn't start with any of these four:

* **`admin` for everyone**, through `default_role` or a group pattern such as `*`. Give `admin` only to named groups. Callers with a lower role see only what they created.
* **An `issuer_url` that starts with `http://`.** Move the issuer to HTTPS.
* **A secret manager address that starts with `http://`.** Use `https://`, and check variables such as `AWS_ENDPOINT_URL` too.
* **The sample server API key**, `<pick-a-strong-server-api-key>`. It's publicly known, so replace it.

One of them is enough to keep the server down, so check all four before the maintenance window.